When an answer drawn from a MotherDuck data warehouse needs to be kept and passed along to teammates, the MotherDuck integration listed in the Claude marketplace can turn it into an interactive visualization. Such a visualization can be saved and shared, and the listing says it keeps current with the latest data. MotherDuck calls these visualizations Dives.